**Q: Could someone walk me through MCP tool-list caching with real numbers? The abstract rules aren't clicking.**

The Model Context Protocol proposal SEP-2549 (created 2026-04-09, status Final) uses this example. A client calls `tools/list` and the server answers:

```
{ tools: [...], ttlMs: 300000 }
```

The `ttlMs` field is a time-to-live in milliseconds, so 300000 makes the response fresh for 5 minutes. Two minutes later the client needs the list, finds the cache still fresh, and uses the cached copy with no request. Three minutes after that the TTL has expired. When the client needs the list then, the cache is stale, so it calls `tools/list` again. The current MCP specification, not SEP-2549, is authoritative for later changes.